**The access ladder and its evidence in the custom-connector skill**

The custom-connector skill belongs to Claude for Manufacturing, a reference-implementation plugin in Anthropic's `claude-plugins-official` repository. In Step 3 of its workflow, Claude is told to work an access ladder in order: vendor MCP, community MCP, documented API, database access, Zapier, export. Each option is a rung, or tier, and `reference/access-ladder.md` describes them in detail. The rule is "Do not build before checking what already exists", and the skill's reason is that most of the time something does.

A rung is reported in the connection plan by the call that checked it. If a registry search ran, the plan can say that the public MCP registry was searched for SAP and nothing official was found. Claude is told never to claim that it checked the connector directory, or that three connectors are installed on the account, unless the account's own connector listing was queried in that run. The tools that happen to be loaded in the session are not that listing. A rung that could not be checked is recorded as not checked, with the reason.

Tier 2, the community MCP, has to be searched by Claude with the available tools, and findings are marked community and unverified. If the session has no search tool, Claude says that the rung was not checked and why. It then lands on a tier in the same turn, with reasons: Tier 2 found and reviewed, or Tier 3 because nothing at Tier 2 was found or fit.

The vendor's and publisher's own documentation comes first. An auth method, paging scheme, endpoint name or rate limit that no official source in the run states stays *unknown*. A community README that contradicts the vendor is reported as a contradiction and left unresolved. Links the run did not open are never given, and effort estimates are labelled *provisional* with their assumptions.